**Briefing: confidentiality in commercial-legal matter workspaces**

**Subject.** The matter-workspace skill in the commercial-legal plugin, published in the GitHub repository anthropics/claude-for-legal, separates the context of one client or engagement from another by giving each matter a folder under `matters/`.

**What each matter records.** Every matter has a `matter.md` file with its slug (the folder's short name), opened date in YYYY-MM-DD form, status and confidentiality level. The level is standard, heightened or clean-team. The file's sections are Parties, which names client and counterparty, then Matter type, Key facts, Matter-specific overrides, Related matters and Notes on confidentiality.

**The header.** At the top of `matter.md` stands a work-product header drawn from the `## Outputs` section of the plugin config. It is not the same for every user: it varies by role, according to `## Who's using this` in the practice-level CLAUDE.md, the practice profile.

**Sensitive matters.** When the level is heightened or clean-team, "Notes on confidentiality" states the reason and who may see the matter files. It also says whether cross-matter context is permissible for that matter even if the setting is globally on.

**The default separation.** That global setting is the `Cross-matter context:` flag in the practice-level CLAUDE.md, which starts as `off`. While it is `off`, the skill's rule is that a skill working in matter A never reads files in `matters/B/` for any other B. The skill presents this confidentiality as the reason the setting exists.

**What stays with the firm.** No conflicts check is run; the practitioner or firm handles conflicts, and intake records only what the user declares. Retention is not enforced either. Closing a matter archives it rather than deleting it, and retention policy lies outside the skill's scope.